**Mod drawing errors in transcript rows on older Claude Code versions**

An error raised while Claude Code draws a mod's `ui.render` output, from the returned tree or from the `props` passed to `next`, appears as a line such as `first-mod: ui.render (ToolUse) threw while drawn: <error>; the engine drew its own`. The outcome used to be more severe in a transcript row. Until v2.1.289, that error shut down the session, and the message shown was `Claude Code exited after an unrecoverable interface error`.